A developer runs a recipe-scaling app that calls Claude to adjust ingredient quantities. She checks quality by pasting three favorite recipes into it and eyeballing the output, and she wants something repeatable that yields a number. The `claude-api` skill has a command for this:

```
/claude-api build-eval
```

The command builds an eval, meaning a set of inputs, a way to run the app on each one, and a way to grade each output. Claude works by interview: it asks her questions and pauses for her approval of the inputs and the grading method. The goal is a runnable eval that she trusts. A document describing how evals work would not meet that goal, so she should expect something that runs against her recipe app and produces grades.